An upgrade from `claude-opus-4-7` to `claude-opus-5-6` is scheduled for a subtitle-editing tool on the Claude API. The tool summarizes early discussion and preserves the latest line edits exactly, and that behavior has to survive the switch.

It relies on keep-tail compaction (beta, header `compact-2026-09-04`), and both models are supported. The full list by family:

- Opus: `claude-opus-4-6`, `claude-opus-4-7`, `claude-opus-4-8`, `claude-opus-5`, `claude-opus-5-5`, `claude-opus-5-6`
- Sonnet: `claude-sonnet-4-6`, `claude-sonnet-5`, `claude-sonnet-5-5`, `claude-sonnet-5-6`
- Haiku: `claude-haiku-5-5`
- Fable: `claude-fable-5`, `claude-fable-5-1`, `claude-fable-5-2`
- Mythos: `claude-mythos-preview`, `claude-mythos-5`, `claude-mythos-5-1`, `claude-mythos-5-2`

All eighteen are in beta on the Claude API's Messages API. Other platforms can carry a shorter list: Amazon Bedrock, for instance, includes Claude Opus 4.7 but not Claude Opus 5.6, while Amazon Bedrock (bedrock-runtime) includes both.